An aquarium-care app has not settled how it will reach Claude on AWS, but its prompts are due this week. The bot diagnoses water-chemistry trouble thoroughly, then answers feeding questions with less effort, and the developer wants a model that survives any routing decision.

Per-message effort (beta, Messages API) changes the effort level mid-conversation through an empty `system` message, and each AWS route has its own model list:

- **Amazon Bedrock:** Claude Fable 5.1, Mythos 5.1, Opus 5.5
- **Amazon Bedrock (`bedrock-runtime`):** Claude Fable 5.2, Mythos 5.2, Fable 5.1, Opus 5.6, Opus 5.5, Sonnet 5.6
- **Claude Platform on AWS:** Claude Fable 5.2, Fable 5.1, Opus 5.6, Opus 5.5, Opus 5, Sonnet 5.6, Sonnet 5.5, Haiku 5.5

Only Claude Fable 5.1 and Claude Opus 5.5 appear on all three. One detail still varies: `bedrock-runtime` takes `mid-conversation-output-config-2026-07-01` in the body's `anthropic_beta` array instead of a header.